**Order and roles of messages in a Claude API tool loop**

Tool results go into the conversation history under the user role, and Claude's replies go in under the assistant role. Order matters within each pass of a tool-use loop on the Claude API: the reply is saved first, then the code looks for a tool request, and any results are saved before Claude is called again. Because the save precedes the check, the final answer also ends up in the history. In Python helper form, the two steps are:

```python
add_assistant_message(messages, response)       # before the tool check
add_user_message(messages, tool_result_blocks)  # before the next call
```